# Worked example: one feature through the four Ds

Suppose a product engineer hears from a customer, "I can never find last month's orders." The steps below apply the 4D Framework (Delegation, Description, Discernment, Diligence) as taught in the Claude Academy course AI Fluency for Builders. The scenario is illustrative.

**Delegation.** The engineer decomposes the customer problem across the builder's toolkit and decides what role AI plays at each stage. She might hand AI the implementation of a search screen and keep for herself the judgment about which problem is worth solving. Before any code exists, she writes acceptance tests that define done, for instance that a customer can reach an order from the previous month.

**Description.** The complaint is messy, and AI needs something it can act on. The course's method for closing that gap is the Description Chain, which translates a user need into a precise instruction.

**Discernment.** When the generated code arrives, running without errors is not the bar. The engineer evaluates it across five lenses: correctness, quality, fit, experience and responsibility. She critiques the AI-built interface too, and makes the feedback specific enough to act on. "The date filter is hidden below the results, so move it above them" qualifies, and "make it nicer" does not.

**Diligence.** Ownership covers whether the feature should exist at all and whether it serves users after launch. The engineer makes one of three calls: ship it, fix it or stop it. Feedback loops and tests serve as her safety net.